Unknown business logic and edge cases often come to light when a team extracts what its old code actually does and lists the current behavior in an inventory. The same inventory makes it easy to judge which parts to change or drop, which in turn settles the choice between a behavior-preserving transform and a reimagine that modifies behavior. For these reasons, getting to understand the existing system is often a good opening move when defining a modernization's end state, according to Anthropic's code modernization guide by Jonah Ezekiel and Lexie Tonelli.